**Q: What's a reasonable way to structure the code around a failed join in the Zoom Video SDK for Web?**

The partner-built Zoom plugin's example handler wraps `client.join(topic, signature, userName, password)` in try/catch and branches on the text of `error.reason`. A reason that includes 'signature' means regenerating the signature and retrying. One that includes 'Session' means showing "Waiting for host..." and polling. One that includes 'Permission' means guiding the user to enable permissions. The error is logged in every case.

```javascript
try {
  await client.join(topic, signature, userName, password);
} catch (error) {
  if (error.reason?.includes('signature')) {
    // Regenerate signature and retry
  } else if (error.reason?.includes('Session')) {
    // Show "Waiting for host..." and poll
  } else if (error.reason?.includes('Permission')) {
    // Guide user to enable permissions
  }
  console.error('Join failed:', error);
}
```